**`clear_at` on system messages**

`clear_at` sets how long a system message's text stays in front of the model in the Claude API's beta Messages endpoint. It is permitted only on `role: "system"` messages. The default, `"never"`, renders the text on every request that includes the message. With `"next_user_message"`, the text is rendered only for the user turn it follows. As soon as a later `role: "user"` message exists in `messages`, the model stops seeing it, though the message remains in the array and should be sent unchanged.

```json
{"role": "system", "content": "Reply in one line.", "clear_at": "next_user_message"}
```